# Questions and Answers on Querying Data Through Grafana

These answers follow the Grafana HTTP API reference in the grafana-api skill of Anthropic's claude-tag-plugins repository.

**How is the time window of a query given?**
`POST /api/ds/query` takes `from` and `to`. Each can be a millisecond epoch, as a string or an int (for example `"1700000000000"`), or a relative value such as `now-1h`.

**What goes in each query?**
Entries in the `queries` array carry `refId` (the query's label, such as `"A"`), `datasource: {"uid": ...}`, `intervalMs` and `maxDataPoints`, plus fields particular to the datasource. Several queries run in a single call when their `refId`s differ.

**Which fields do InfluxDB, Elasticsearch and CloudWatch need?**
InfluxDB takes `query` in InfluxQL or `rawQuery`, while Flux goes in `query` with `queryType: "flux"`. Elasticsearch takes a Lucene `query` along with `bucketAggs`, `metrics` and `timeField`. CloudWatch takes `namespace`, `metricName`, `dimensions`, `statistic`, `region` and `queryMode`.

**What does the response look like?**
Results arrive as Grafana data frames, grouped under each `refId`:

```
{"results": {"<refId>": {"frames": [{"schema": {...}, "data": {"values": [[...], [...]]}}]}}}
```

**How does a failed query show up?**
Grafana sets `results.<refId>.error` and `results.<refId>.errorSource`, and `frames` comes back empty.

**Can a caller reach the datasource's own API instead?**
Yes. `GET/POST /api/datasources/uid/{uid}/resources/{path}` proxies the request to it. For a Prometheus datasource, the listed paths include `.../resources/api/v1/metadata`, `.../resources/api/v1/label/__name__/values` and `.../resources/api/v1/series`.